**OpenTelemetry support in the Anthropic SDK: purpose**

OpenTelemetry support is a stable feature of the Anthropic SDK for tracing what the SDK does on an application's behalf. It covers the requests that the SDK sends and the tool uses that the tool runner runs, and it describes each one as a span, a record of a single operation within a trace. The spans can be sent to an observability platform. There they don't stand apart: they are nested in the traces that the application already produces.